A crowdfunding site polishes campaign pitches with non-streaming Claude calls from Python and from Ruby. During a test, the main model declines and the first of two backup models returns an error. Python throws right away, while Ruby delivers an answer from the second backup.

Both results are expected from the client-side refusal fallback middleware (beta), because SDKs treat a failed non-streaming retry differently. Python, TypeScript and Java raise the error. Go and PHP raise it too, although after a 400 error they first resend a retry that had a credit token once without it. C# and Ruby continue with the next entry in the fallback list.

Those last two part ways when the final entry fails: C# raises that entry's error, and Ruby returns the refusal. The site's Python code needs exception handling around the call, and its Ruby code needs a check for `stop_reason: "refusal"`.